Priya, a platform engineer, manages her company's Anthropic organization with Terraform. Colleagues have connected cloud storage buckets to it, and she wants her configuration to read the list of them without changing anything.

The Anthropic Terraform provider, installed from the Terraform Registry address `anthropics/anthropic`, has a data source for this job: `anthropic_beta_external_storages`. It lists External Storage entries and returns them in `items`, a read-only list attribute with one object per entry. Since `items` is read-only, Priya references it elsewhere and never assigns it.

```hcl
data "anthropic_beta_external_storages" "all" {}

output "storages" {
  value = data.anthropic_beta_external_storages.all.items
}
```

The provider is in public beta, and Anthropic warns that breaking changes may require updates to a configuration as development continues.